Unfinished work comes in two kinds when a Claude conversation is summarized for continuation. Some of it is underway, and the summary needs the task, quotes marking the exact stopping point, and whatever partial results or intermediate state exist. The rest has been requested but not begun, and each item should be marked as "explicitly requested" or "implied/assumed." The session memory prompt in the Claude Cookbook recipe "Session memory compaction" (Anthropic Python SDK) files the first kind under Active Work and the second under Pending Tasks.